**Confirming a repair instead of assuming it**

How does a developer know that a re-rendered system prompt really was invalidating `thinking` blocks on Claude Fable 5.1, and that the repair stopped it? Both answers come from what the Claude API returns: first as proof of the break under preserved thinking, the check that history must match a block's `signature`, and then as proof of the fix. Only one edit is addressed at a time. This is the method of the `/claude-api preserved-thinking-migration` workflow.